A product manager at a publishing house, Kwame, reads an odd summary produced during an agent session. He asks his developer which agent handled that strand of work, with what instructions and on what model.

The developer calls Get Session Thread, a beta Claude API endpoint for Managed Agents (`GET /v1/sessions/{session_id}/threads/{thread_id}`), and reads the `agent` field, which describes the thread's agent. In the example response it holds `id` (starting with `agent_`), `name`, `description`, `system`, `model`, `execution_identity`, `mcp_servers`, `skills`, `tools`, `type` and `version`. The `model` object has `id`, `effort`, `inference_geo` and `speed`.

The sample agent is named `Researcher`, at `version` 1, with model `id` `claude-opus-5-5`, `effort` of type `low` and `speed` `standard`. For Kwame's question, the developer reports `name`, the `system` text and `model.id` from the real thread.